**Python example for keeping a Claude task budget after I compact history client-side?**

Track the tokens spent before compaction in your own code, subtract them from `total`, and pass the difference as `remaining`:

```python
# Tokens spent before compaction, tracked client-side
tokens_spent_so_far = 45000

output_config = {
    "effort": "high",
    "task_budget": {
        "type": "tokens",
        "total": 128000,
        "remaining": 128000 - tokens_spent_so_far,
    },
}
```

A task budget is an advisory token allowance for Claude's whole agentic loop, and `remaining` carries over what is left of it. Here that comes to 83,000 tokens. The feature is in beta on the Claude API, so with the Anthropic Python SDK you pass this `output_config` to `client.beta.messages.stream` along with `betas=["task-budgets-2026-03-13"]`. The 45,000 stands for the usage of messages your code has removed from the history.